The human-resources plugin, also called the HR plugin, is a people operations plugin in Anthropic's knowledge-work-plugins repository on GitHub. It was designed primarily for Cowork, Anthropic's agentic desktop application, though it also works in Claude Code. Its README names five areas where it helps: recruiting, onboarding, performance management, policy guidance and compensation analysis. The plugin works standalone with input the user provides, and it gains more when an HR team connects its HRIS, ATS and other tools.